**Claude Opus 5.6 on Bedrock: is an S3 bucket required for EFS?**

*Only running Claude Opus 5.6 on Amazon Bedrock. Do I still have to create a bucket for Enterprise Frontier Safeguards?*

Possibly not, but find out first. Before setting up Enterprise Frontier Safeguards (EFS) for Claude Opus 5.6, look into how data retention works for that model on Bedrock. Should AWS confirm that zero data retention is on for Claude Opus 5.6, you can go without an Amazon S3 bucket for it.

The confirmation from AWS is the condition. Without it, the general rule applies: EFS on Bedrock, which is in beta, becomes live only when your own bucket is connected.